**Q: Our MCP proxy server has one static client ID with a third-party provider. The provider handles consent on its side, so I figured we can forward users straight there. Anything wrong with that?**

Forwarding directly breaks a requirement. The Model Context Protocol (MCP) authorization specification (2026-07-28) says that MCP proxy servers using static client IDs MUST obtain user consent for each dynamically registered client, and they must do so before forwarding to a third-party authorization server. The third party may then require additional consent of its own, but that comes on top of your step. The rule counters confused deputy attacks, in which attackers exploit an MCP server acting as an intermediary to third-party APIs and use stolen authorization codes to get access tokens without the user's consent.